**32 MiB: the publishing limit set in Claude Code 2.1.352**

32 MiB became the largest size for a published page or file with the release of Claude Code 2.1.352. It replaced a ceiling of 23 MiB, which means a 30 MiB file was over the old limit and is within the new one. The tool that does the publishing, and to which the limit applies, is the Artifact tool.